Each time a new AI model launches, a pharmacologist reads its leaderboard scores, tries a random question or two, and still cannot say whether it would help with his assay analysis.

Claude Academy's AI Fluency for Scientists course (beta) covers this in "Set benchmarks for the progress that matters to you." The course points out that new models come out often and that their public scores say little about your own work. It gives him a repeatable way to measure whether AI is improving at the tasks he cares about, and has him decide in advance what he will do when it does. He ends up with his own benchmark, a five-task test, so that when a new model appears he can tell in minutes whether it is better at his work.